**Which organization issues the link for Foundry traffic?**

*We use a Microsoft Foundry deployment hosted on Anthropic and have more than one Claude API organization. A customer wants a Verification Portal enrollment link. Can any of them create it, or should I call Foundry?*

Use the Claude API organization that created the customer's user profile. That is where the enrollment link is made when your deployment is a Microsoft Foundry one hosted on Anthropic.

Calling Foundry isn't an option, because Microsoft Foundry doesn't offer `POST /v1/user_profiles/{id}/action_urls`, the endpoint that creates the link. The link lets the end customer connect their user profile to their own Anthropic organization.